**Tightening a container that is already in place**

Nkechi, a security engineer, already runs each third-party Model Context Protocol (MCP) server on her Linux workstation in a container. She wants more layers in case a server turns hostile.

The next step is hardening the container itself. A seccomp profile limits the system calls the container can make. A Linux security module such as AppArmor or SELinux limits what it can reach. Often this takes no more than enabling the distribution's defaults.

Beyond that, Nkechi can run local MCP servers under a microVM or in a separate user account. She should pair the isolation with network controls, such as denying network access or filtering outbound traffic, so the sandbox also cannot exfiltrate what little it can see.